An image that runs as root, keeps every Linux capability and allows writes to its root filesystem will not be flagged by Anthropic, which performs no inspection or verification of images used for self-hosted Claude Managed Agents sandboxes (beta). Fixing each weakness falls to the developer: switch to a non-root user, remove the capabilities that aren't needed, and set the root filesystem to read-only. This area of ownership is known as sandbox image quality and runtime hardening.